An exported copy of someone's messages goes stale, while a roundup of unread items should match the current state of each tool. The message sweep in Claude Cowork reflects what is unread right now in Slack, Teams and Gmail because it does not work from an export. Claude reads all three tools live through the connectors that the user has added.